`open_runs.discard(event.workflow_run_id)` is the first of two statements a Python client runs when a Claude Managed Agents (beta) stream delivers `workflow_run.status_ended`, the end of a dynamic workflow run. It removes the run from the set of open run IDs. The second statement prints the ID with `event.result.type`:

```python
case "workflow_run.status_ended":
    open_runs.discard(event.workflow_run_id)
    print(f"Run {event.workflow_run_id} ended: {event.result.type}")
```

The branch has no exit, so the loop reads the next event. TypeScript mirrors it with `openRuns.delete(event.workflow_run_id)` and a log of the same two fields.